**Q: Checking my understanding: a Zoom chat bot gets its token with client credentials, and I don't have to add the bot scope by hand?**

Both points are right, according to the Zoom plugin's `build-zoom-team-chat-app` skill. The Zoom Chatbot API, the bot type of Team Chat integration, sends messages under your bot's identity and requires the Client Credentials grant (`client_credentials`). Its scope, `imchat:bot`, is added automatically. Messages go out with `POST https://api.zoom.us/v2/im/chat/messages`. The skill's example requests the token this way, where `credentials` is the base64 encoding of the Client ID and Client Secret joined by a colon:

```javascript
const response = await fetch('https://zoom.us/oauth/token', {
  method: 'POST',
  headers: {
    'Authorization': `Basic ${credentials}`,
    'Content-Type': 'application/x-www-form-urlencoded'
  },
  body: 'grant_type=client_credentials'
});
```